**Worked example: adapting Anthropic's front-end design skill for Tailwind**

This example follows a pattern that Andrew Qu, Vercel's Chief of Software, described to Anthropic. Qu built skills.sh, a registry on top of Anthropic's open Skills spec where developers find and install skills, which are packages of knowledge that an AI agent can use.

*The situation.* A developer wants the best practices in Anthropic's front-end design skill. That skill talks about composing CSS classes, but this developer prefers Tailwind.

*Step 1: install.* Every install from skills.sh produces a local copy, so the original skill ends up in the developer's own repo.

*Step 2: remove what doesn't fit.* The developer deletes the part about composing CSS classes.

*Step 3: substitute.* In its place goes a description of how the developer composes classes in Tailwind.

*The result.* The repo now holds a personalized skill built on the best practices of the original version. Qu said he has watched people edit installed skills in this way to fit their codebase and the libraries they use.

*Why the registry works like this.* Qu said he always imagined skills as "a kind of mutable knowledge." The design of skills.sh from the start was that a user downloads knowledge that is good by default, and that it evolves over time to fit the user's needs better than the defaults would.

The same design explains his answer to a related question. Asked whether LLMs authoring and improving skills themselves changes what a registry like skills.sh is for, Qu said he didn't think so, because that development is in line with how he designed skills.sh from day one.